# How to send a first request to Claude Platform on AWS in Python

Claude Platform on AWS, the Anthropic-operated way to use the Claude API through an AWS account, exposes the same endpoints as the first-party API. Three things differ: the base URL, whose hostname is `aws-external-anthropic.{region}.api.aws`, the authentication method, and the `anthropic-workspace-id` header. The Python SDK's `AnthropicAWS` client, which is in beta, handles SigV4 signing, the URL and the header. These steps assume that account setup and credentials are already in place.

1. **Install the client** with `pip install -U "anthropic[aws]"`.
2. **Set two environment variables.** `AWS_REGION` supplies the region and `ANTHROPIC_AWS_WORKSPACE_ID` supplies the workspace. Passing `aws_region` or `workspace_id` to the constructor overrides them.
3. **Check retention terms if they apply.** An organization with a Zero Data Retention (ZDR) arrangement should confirm that it extends to Claude Opus 5.6 before calling that model. Claude Opus 5.6 is a Covered Model, which requires 30-day data retention unless the organization qualifies to use it under ZDR.
4. **Send the message.**

```python
from anthropic import AnthropicAWS

client = AnthropicAWS()

message = client.messages.create(
    model="claude-opus-5-6",
    max_tokens=1024,
    messages=[{"role": "user", "content": "Hello!"}],
)
print(message)
```

The workspace ID travels in the `anthropic-workspace-id` header and tells the platform which workspace the request targets. Inference and resource requests must include it, among them calls to the Messages API, Models API, Files API and Claude Managed Agents endpoints. Admin API requests do not require it.

If the client finds no workspace ID, it fails with an error. It also fails when it needs a region and none can be found.